**Surely only the biggest, newest Claude models can leave a tool call running? We use Haiku on Google Cloud.**

Claude Haiku 5.5 qualifies. Async tools, which let your application mark a slow call as running and send the outcome later, share one Messages API model list across four platforms: the Claude API, Claude Models on Google Cloud (Anthropic managed), Claude Models on Google Cloud (Google managed), and Microsoft Foundry (hosted on Anthropic). By family, the list is:

- Claude Fable 5.2, 5.1, and 5
- Claude Mythos 5.2, 5.1, and 5
- Claude Opus 5.6, 5.5, 5, and 4.8
- Claude Sonnet 5.6, 5.5, and 5
- Claude Haiku 5.5

Amazon Bedrock, bedrock-runtime, Claude Platform on AWS, and Foundry hosted on Azure each have shorter lists.